Getting a plugin into review for Anthropic's directory means naming and validating its repository (**Source**), checking how it will appear (**Listing details**), answering questions about data (**Data handling**), confirming a contact email and acknowledgements (**Compliance**), and confirming everything (**Review and submit**) before selecting **Submit for review**. The developer reaches this sequence at claude.ai/directory/manage by selecting **Submit new** and then **Plugin bundle**.